**Why would Claude Code's auto mode block a git command that throws away my changes?**

One cause is a tradeoff introduced in Claude Code 2.1.329. That release changed auto mode to run `git status` less often, with the aim that most requests wait less in large repositories. The consequence is that a git command that discards changes may be blocked until the working tree has been checked. The block is possible, not guaranteed, and it lasts only until that check happens.